Dana runs operations at a mid-sized law firm. A partner has asked her how much is inside the legal AI toolkit that an associate keeps mentioning, and which document to read first.

The toolkit is Claude for Legal, in Anthropic's GitHub repository anthropics/claude-for-legal, a collection of reference agents, skills and data connectors for legal workflows. According to its QUICKSTART.md, it contains 12 practice-area plugins, 5 managed-agent cookbooks and 16+ connectors.

Two documents serve different readers. QUICKSTART.md is billed as a 60-second install guide that gets a user to the point of using the plugins. README.md is the full reference. Dana can therefore give the partner the three counts, send QUICKSTART.md to anyone who wants to install a plugin, and send README.md to anyone who wants the details.